A container image might be built without its `configs/production.json` file while the deployment still asks the Anthropic SDK for the profile `production`. Even with valid Workload Identity Federation environment variables in place, the SDK raises an error instead of trying them. An explicitly named profile outranks those variables, and it must exist at `configs/<name>.json` under the SDK's configuration directory. The variable that names the profile and causes this behavior is `ANTHROPIC_PROFILE`.